Choosing a thinking mode or turning on the token-efficient tools beta during a headless run of Anthropic's computer use demo is done through the environment, not through positional arguments:

```python
if thinking := os.environ.get("THINKING"):
    sidebar.get_by_text(thinking, exact=True).click()
    time.sleep(2)
if os.environ.get("TOKEN_EFFICIENT"):
    sidebar.get_by_text("Enable token-efficient tools beta", exact=True).click()
    time.sleep(2)
```

The thinking value is `Off`, `Adaptive` or `Extended`, and `TOKEN_EFFICIENT=1` ticks the checkbox. A sample invocation sets `THINKING=Adaptive` and targets `claude-sonnet-5` with `computer_toolset_20260801` on port 18501, waiting up to 240 seconds. The code is from `drive.py` in the claude-quickstarts `verify` skill.